**Q: How many skills come in the Crossbeam Skills plugin? Names?**

There are six. The Crossbeam Skills plugin in the Claude marketplace includes these skills:

- `crossbeam-api-guide`
- `crossbeam-co-sell-copilot`
- `crossbeam-ecosystem-prospecting`
- `ecosystem-informed-account-brief`
- `ecosystem-informed-outreach-writer`
- `ecosystem-powered-pipeline-prioritization`

Three of the names start with `crossbeam-` and three start with `ecosystem-`. In the order listed, they handle choosing a way to access Crossbeam data, bringing a partner into an account, building a prospecting list, producing an account brief, drafting outbound emails and ranking accounts by signal strength.